Having Claude bring up another of the user's Code sessions alongside the current local one became possible on 2026-12-01, even when Claude hadn't started that other session. The capability was a change to split view in Claude Desktop v18.19841.1. It came with a side effect: the opened session could start and carry on with its work, as it would if opened by hand. Claude requested permission beforehand in three modes: Manual, Accept edits and Plan.